Ando is a plugin listed on the Claude marketplace, described in its listing as team messaging for people and AI agents. With Ando added to Claude, a user can read the conversations that a team shares, look up decisions together with links back to where they were made, and send team updates that carry context. The listing pairs these three abilities (reading shared conversations, finding decisions with source links, and sending contextual updates) as the core of what the plugin offers.